SEP-2133, the Model Context Protocol (MCP) Extensions proposal created 2025-01-21, credits extension repositories with two practical benefits. First, they avoid a failure case in which different extensions in one area work in incompatible ways. Second, they provide a way to delegate much of the governance work to the maintainers of each repository. An extension here means an optional addition to the MCP specification that goes beyond the core protocol. SEP-2133 has Final status and is preserved as a historical record, so it does not show later protocol changes.